Anthropic SDK middleware, code that intercepts the SDK's requests and responses, supports Managed Agents in beta, for all models, on three platforms:

- Claude API
- Claude Platform on AWS
- Claude Models on Google Cloud (Anthropic managed)

On Amazon Bedrock, Amazon Bedrock (bedrock-runtime), Claude Models on Google Cloud (Google managed) and Microsoft Foundry, middleware support is listed only for the Messages API.